# Glossary: terms for Anthropic programs on a partner platform

**User profile.** A Claude Platform record for one end customer of a platform. The platform sends its ID on every request made for that customer.

**Verification Portal.** Anthropic's site at `portal.anthropic.com`, where organizations apply to programs and link user profiles.

**Linking a user profile.** Connecting the profile to the end customer's own Anthropic organization. It is not an approval. Afterward, whatever programs the organization is approved for apply to requests that include the profile's ID.

**Cyber Verification Program access level.** The exception to that rule. The end customer switches levels on one linked user profile at a time, from the program's page in the portal, and a level takes effect only where Anthropic permits it for the platform.

**Linked accounts.** The portal area in which an end customer finds the user profile they linked.

**`programs`.** The field on a retrieved user profile that reports which programs apply to it. It holds one key per program. The C# and Go SDKs call it `Programs`.

**`cyber`, `efs`.** Two examples of keys in `programs`, spelled `Cyber` and `Efs` in C# and Go. The name `efs` stands for Enterprise Frontier Safeguards.

**`null` program value.** Anthropic has no status to report for that program. When programs aren't enabled for the platform's organization, all of the keys hold `null`.

**Data retention exemption.** What a platform checks for an end customer who applied for zero data retention (ZDR). The platform confirms that the exemption is `active` first, and gives the customer ZDR only after that.